**Q: My Kubernetes control run is done. How do I now run the egress check under the same restrictions as my Claude Code runner pods?**

With the self-hosted Agent Proxy (public beta), start a new pod named `egress-check` from the runner's pod template. Set `command: ["sleep", "3600"]`, and leave out the template's arguments, probes, secret and init container. If you opened direct API access, add the `direct-api` label to the pod too.

Once the pod is running, set the script's `NODE` value for that pod's node, for example `NODE='10.0.0.5 fd00::5 fe80::1%eth0 10250'`. Then, from a shell with access to the cluster, run `egress-check.sh`, the script that tests what the runner egress rule blocks:

```bash
kubectl -n claude-runners exec -i egress-check -- bash -s < egress-check.sh
```